Time to first visible output is the wait that usually matters for a voice turn or for a chat that streams, according to the defaults of the `/claude-api latency-optimize` workflow for Claude applications. The metric, also called TTFT, generally measures how long until the first text or tool call appears, after any thinking. Voice narrows that definition: only the first text counts, because a tool call isn't speech.